# Pre-release checklist for async streaming with the Anthropic Java SDK

A team shipping a live chat view backed by the Claude API can walk through these items before release.

**Chunks are used on arrival.** `createStreaming` returns the response as a stream of chunks, each of which can be processed as soon as it comes in. Confirm that the code updates the view per chunk.

**Failure and completion are both handled.** An `AsyncStreamResponse.Handler` passed to `subscribe()` covers both cases. `onNext` runs for each chunk. `onComplete` receives an `Optional<Throwable>` that holds a value when the stream failed and is empty after a normal end.

```java
client.async().messages().createStreaming(params).subscribe(new AsyncStreamResponse.Handler<>() {
    @Override
    public void onNext(RawMessageStreamEvent chunk) {
        IO.println(chunk);
    }

    @Override
    public void onComplete(Optional<Throwable> error) {
        if (error.isPresent()) {
            IO.println("Reply interrupted");
        } else {
            IO.println("Reply complete");
        }
    }
});
```

Here `params` is a `MessageCreateParams`.

**The handler executor is a deliberate choice.** To control where stream handlers run for every stream on the client, set it on the builder:

```java
AnthropicClient client = AnthropicOkHttpClient.builder()
    .fromEnv()
    .streamHandlerExecutor(Executors.newFixedThreadPool(4))
    .build();
```

**That bounded pool isn't reused for `completionExecutor`.** The completion executor starts async requests and processes their responses. Every async stream occupies a `streamHandlerExecutor` thread for as long as it lasts, so in a shared bounded pool a few streams could claim all the threads and hold up the remaining async calls.

**Output calls match the JDK.** The SDK supports Java 8 and later. On versions before JDK 25, replace `IO.println(...)` with `System.out.println(...)`.